The team behind a recipe-planning app keeps its assistant's definitions in a spreadsheet, with rows labelled "v3", "v3 final" and "old, do not use". Each change means copying a row and building a fresh assistant. Nobody is sure which revisions exist.

On Claude Platform, an agent in Claude Managed Agents has a lifecycle that replaces this bookkeeping. It includes four operations: create, update, list-versions and archive.

The recipe team would use create once for the meal-planning agent. When the definition needs a change, they use update on that agent. To answer the question of which revisions exist, they call list-versions. An agent that has been retired gets archive, in place of a warning typed into a spreadsheet cell. The parameters for these operations are described on the Agent Setup page at `https://platform.claude.com/docs/en/managed-agents/agent-setup.md`.